A new major release of the Anthropic Python SDK is the route to a different Claude API version. Each major version of the `anthropic` package uses the API version that was current when it was released, so installing a newer major version moves your requests forward. Minor upgrades do not have this effect, because the API version follows the major number only. As a concrete case, API version `2026-10-21` arrives with SDK release 2.0.0, the first release to use it.